**Q: Have Cell Ranger output. How do I get spliced/unspliced counts for veloVI?**

Run velocyto on it. In the veloVI workflow of the scvi-tools skill (bio-research plugin, Anthropic's knowledge-work-plugins repository), the route from BAM files to counts is the `velocyto run10x` command, which takes the Cell Ranger output directory followed by a GTF gene file:

```bash
velocyto run10x /path/to/cellranger_output /path/to/genes.gtf
```

The result is a loom file with spliced and unspliced layers. Spliced counts represent mature mRNA with introns removed, and unspliced counts represent newly transcribed RNA that still contains introns. RNA velocity analysis models both, so generating these counts is Step 1 of the workflow, before any loading, preprocessing or veloVI training.